**Q: Once a Kolena Agent has been set up in Claude, am I right that I can just ask about the results and see where each answer came from?**

Yes, that matches what Kolena's listing in the Claude marketplace says. After you build a Kolena Agent, meaning a document review codified into rules that run on each new file, you can put questions to it such as "which invoices weren't approved last week, and why". According to the listing, what comes back is the answer the workflow exists to produce. Its examples are the exceptions to chase, the renewal dates, and the figures that feed your model. Each of these, the listing says, is traced to the page it came from.